On the train to work, Emeka used the Claude mobile app to start a lengthy coding job. Now he is at his desk and would rather finish it on the command line than keep squinting at his phone or explain everything again from scratch.

Teleport handles that handoff. A long-running task started in Claude Code on the web or in the Claude mobile app can be pulled into the terminal with one command:

```bash
claude --teleport
```

One condition applies: Teleport requires a claude.ai subscription. Emeka has one, so the task he began on his phone moves into his terminal and he continues it there.